**Q: I'm new to this. If handing work between agents loses information, why do people still add a separate agent to check results?**

Checking needs very little information to be handed over. That separate agent is a verification subagent: a dedicated agent whose sole responsibility is testing or validating the main agent's work. Anthropic's article "Building multi-agent systems: When and how to use them" says the pattern consistently works well across domains. It sidesteps the telephone game problem, in which each handoff between agents degrades fidelity, because verification requires minimal context transfer by nature. A verifier can blackbox-test a system without the full history of how it was built.